Renaming the tool to match your project, say to "planner" or "reviewer", isn't an option when you let an executor model ask an advisor model for strategic guidance on the Claude Messages API. This beta feature, enabled with the header `advisor-tool-2026-03-01`, is declared in `tools` with two fixed strings, and neither can be omitted or given another value. Write `name` as `"advisor"` and `type` as `"advisor_20260301"`.